**Q: Why does the ip-legal plugin ask who I am at the start of setup, and what are the choices?**

Part 0 of the cold-start interview in Anthropic's claude-for-legal ip-legal plugin asks who will use the plugin day to day, because the answer feeds the work-product header on every clearance memo, cease-and-desist (C&D) draft and portfolio memo. There are four options:

1. Lawyer or legal professional: an attorney, paralegal, legal ops person or IP specialist working under attorney oversight.
2. Registered patent agent: registered to practice before the USPTO but not a licensed attorney.
3. Non-lawyer with attorney access, such as a founder, brand protection manager, engineering lead or open source officer with an in-house or outside attorney to consult.
4. Non-lawyer without regular attorney access.

For patent agents, the answer also drives a narrower privilege header on USPTO matters only.